**How Claude's arguments arrive in a browser driver**

When Claude calls a browser action through the beta browser toolset in the Anthropic Python or TypeScript SDK, your driver's method for that action, called a member, gets the arguments as a typed object alongside the call context. To annotate members of your `BetaAbstractBrowserToolset20260801` subclass, import the input types from `@anthropic-ai/sdk/resources/beta` in TypeScript or from `anthropic.types.beta` in Python. An example of such a type is `BetaBrowserNavigateInput`.

```typescript
import type { BetaBrowserNavigateInput } from "@anthropic-ai/sdk/resources/beta";
```